Sofia looks after two deployments of the proxy that Claude Code runners and sessions connect to: one on a VM under systemd, one in Kubernetes. She has just opened the VM's service file in an editor and changed a line directly, and she needs the same setting changed in the cluster.

For the self-hosted Agent Proxy on a VM, an edit to the service file itself needs one extra step before the restart:

```
sudo systemctl daemon-reload
```

In Kubernetes, the proxy's environment variables live in the pod spec. Sofia edits the `env` field, rolls out the changed pod spec, and waits for the rollout. In both places, a proxy that stays down longer than a runner's lease can cause the runner to exit and interrupt its sessions.